An IT administrator at a regional library, Odile, looks after a handful of old scripts that still run on a Ruby 2 release. She has started using Claude Code and hoped to get code analysis for those scripts, but she suspected the age of her setup might matter.

It does. The ruby-lsp plugin, the Ruby language server for Claude Code in Anthropic's claude-plugins-official repository, has a single entry under Requirements in its README: "Ruby 3.0 or later". A Ruby 2 installation falls below that minimum, so Odile's machine does not meet the stated requirement as it stands. She needs Ruby 3.0 or a newer version first. With that in place, she can follow the recommended installation:

```bash
gem install ruby-lsp
```